**Q: My requests to `claude-opus-5-6` have nothing in them about reasoning. Am I getting the non-thinking version by accident?**

A: No such version exists for this model. Claude Opus 5.6 uses adaptive thinking, in which the model decides for itself how much to think, and it is always on. What you control is the depth, through the effort parameter, which steers that decision. Since your requests leave effort unset, the Claude API applies the Claude Opus 5.6 default, `medium`. If you want deeper or shallower reasoning than you are seeing, effort is the setting to change. Keep in mind that thinking effort is one of the things that affects actual latency.